**I assumed the "always start on the default model" option was only an org-wide thing. Can I use it for one custom role in Claude Enterprise?**

Custom roles that set their own default model have the same switch in the role editor. It's called "Always start with the default model and effort level," and it makes new conversations start on the default instead of on the model the user last picked.

To turn it on for a role:

1. Click the role you want to edit.
2. Select the Models tab and choose a default model for the role.
3. Turn on "Always start with the default model and effort level."
4. Click "Save role."